**Q: With Gusto connected, what's the first call the payroll-prep skill makes, and when does it give up on Gusto?**

Before pulling anything, the payroll-prep skill in Anthropic's Small Business plugin tells Claude to call `list_payroll_blockers` and translate any blockers into plain English. Those blockers decide whether the run stages in Gusto or ships as a run sheet instead. Next, Claude pulls `list_employees` and `list_pay_schedules`. The skill treats Gusto as not delivering in two cases: either of those lists comes back empty for a company that reports a headcount, or the blockers call returns an error. In those cases Claude is told to stop the Gusto path, say so, and make the run sheet path the outcome.